**A smoke test for a new Claude integration**

*I want one tiny request that proves my Python setup can reach Claude. What do I send, and what should success look like?*

Call the Messages API through the Python SDK with a model, a token limit and one user message:

```python
import anthropic

message = anthropic.Anthropic().messages.create(
    model="claude-opus-5-6",
    max_tokens=1024,
    messages=[{"role": "user", "content": "Hello, Claude"}],
)
print(message)
```

A successful call returns a message with `role` set to `"assistant"`. Its `content` is an array of blocks, for example `[{"type": "text", "text": "Hello!"}]`. Treat that wording as a sample and have your test check the shape. Keep `temperature`, `top_p` and `top_k` out of it, because API version `2026-10-21` and later answer any of them with a 400 error on every model.